**One of my tools takes a long time to finish. Is there something Claude can call when it's just idle until that job is done, and will the API hold the request open?**

The Claude Messages API has a wait tool for this. Declare it in `tools` with type `wait_20261101` and name `wait`. The model calls it when it has nothing to do until a running tool call has a result.

```json
{"type": "wait_20261101", "name": "wait"}
```

The API does not do the waiting itself. Your code handles the pause and decides when to send the next request. You can add the optional `max_wait_seconds` (1 to 86400) to tell the model the longest that one wait may last, but the API doesn't enforce that limit, so your code must end the wait.